**Stopping the shell from expanding an inline `ant` request body**

An agent definition typed inline should reach the `ant` CLI for the Claude API without the shell expanding anything in its system prompt or other fields. To switch expansion off, put single quotes around the word that opens the heredoc, writing `<<'YAML'` instead of `<<YAML`. The closing `YAML` stays unquoted. For a Managed Agent (beta):

```sh
ant beta:agents create <<'YAML'
name: Research Agent
model: claude-opus-5-6
system: |
  You are a research assistant. Cite sources for every claim.
tools:
  - type: agent_toolset_20260401
    default_config: {permission_policy: {type: auto}}
    configs:
      - {name: web_fetch, enabled: true}
      - {name: web_search, enabled: true}
YAML
```